The LSEG plugin for Claude sorts its eight workflows into three areas. Fixed Income & Rates holds four of them: Bond Relative Value, Swap Curve Strategy, Bond Futures Basis and Portfolio Review. FX & Macro holds FX Carry Trade and Macro & Rates Dashboard. Equities & Derivatives holds the last two, Equity Research and Option Volatility.